**Why a review item is readable and who sent it**

When Anthropic flags a message for an organization to review, the beta Compliance API's Get Review Item endpoint records that cause as `{"type": "safeguards_review"}` in the `read_reason` field. The sample response attributes the message to a person, identified by a `user_id` (`user_...`) and an `email_address` that can be null. Other senders can be an API key, a service account or a cloud identity, and clients should accept unknown types in either field. The sample's person-shaped sender is a `user_actor` object, returned under `actor`.